**Checklist after removing `bash` from an agent**

Dropping `bash` from an agent on Claude Managed Agents (beta) is not finished when the update is saved. Check four things. First, confirm that the request resent every tool worth keeping, because an agent update overwrites the full `tools` array (C# and Go: `Tools`). Second, remember that existing sessions are untouched, as the update reaches new sessions only. Third, point each deployment at the new version, since deployments pin one. Fourth, update any agent whose `subagents` or `workflows` names this agent under `predefined_agents` (Java and PHP: `predefinedAgents`; C# and Go: `PredefinedAgents`), because it keeps its pinned version.